**What Anthropic's anti-hardcoding sample prompt asks of Claude**

Anthropic's anti-hardcoding sample prompt, written for current Claude models such as Claude 4.6 and later, requests a high-quality, general-purpose solution built with the standard tools available. It rules out helper scripts, workarounds and hard-coded values, and requires correctness for all valid inputs rather than only the test cases. Its reasoning fits in one line:

```text
Tests are there to verify correctness, not to define the solution.
```

The prompt further asks Claude to speak up about incorrect tests, or a task that is unreasonable or infeasible, instead of working around them.